`system` holds the system prompt of a Claude Managed Agents agent. It is an optional string at the top level of the agent object. A different optional string, `description`, describes the agent and is not the system prompt. The two can appear together in the body for `POST /v1/agents`:

```json
{
  "name": "Test fixer",
  "model": "claude-opus-5-6",
  "system": "You repair failing unit tests and explain each change.",
  "description": "Repairs failing unit tests"
}
```